**Cloud scheduled tasks in Claude Code**

Claude Code cloud scheduled tasks run in the cloud, Anthropic-managed by default. They require neither the user's machine to be on nor a session to be open, and they persist across restarts. Because they work from a fresh clone, they cannot reach local files. MCP servers come from connectors configured per task, permission prompts use auto mode by default, and the shortest interval allowed between runs is 1 hour.